**Briefing for engineering managers: analysis and review with the incident.io connector for Claude**

*Subject.* The incident.io connector, listed in the Claude marketplace on claude.com, covers more than live incident handling. This briefing summarizes what its listing claims about analysis and operational review.

*Organization-wide analysis.* The listing says the connector can analyze three things across an organization:

- incident trends;
- escalation response rates;
- alert noise.

*Supporting information.* Two kinds of context are named. Users can browse their incident.io catalog, and they can query telemetry, provided it comes from connected observability tools.

*Reviews.* The listing also states that users can run structured operational reviews through the connector.

*Related tool names.* Three listed tools are for asking questions: `ask`, `ask_incident` and `ask_telemetry`. The last of these shares its subject with the telemetry capability described above. Two further tools stand apart from the object-based families: `analysis_start` and `feedback`.

*How a team might use this.* A manager preparing a review could ask Claude how incidents have trended, how escalation response rates look across the organization, and how noisy alerts have been. A question about telemetry would depend on the relevant observability tool already being connected. All capabilities here are the claims of the connector's marketplace listing.